# How to trace group, marketplace and grant changes with the Claude Compliance API

When a colleague reports losing access to a shared project or a plugin marketplace, the `activity_types[]` filter on `GET /v1/compliance/activities` narrows the feed to the relevant events. It cannot be combined with `exclude_activity_types[]`.

1. **Check the RBAC (role-based access control) group.** Filter on `group_member_removed`, `group_updated` (made by an RBAC admin or SCIM provisioning) and `group_visibility_updated`. The types `group_project_shares_revoked` and `group_skill_shares_revoked` show a group's project or skill shares in one organization being revoked in bulk. `group_viewed` only says that the group was viewed.

2. **Include failed removals.** `group_member_removal_failed` does not mean the membership is unchanged, because some requested members may have been removed before the failure.

   ```http
   GET /v1/compliance/activities?activity_types[]=group_member_removed&activity_types[]=group_member_removal_failed&activity_types[]=group_project_shares_revoked
   ```

3. **Check the marketplace.** Admin actions appear as `marketplace_created`, `marketplace_updated` and `marketplace_deleted`. When an admin allows an RBAC custom role to manage a marketplace, or stops it, the feed shows `marketplace_manager_role_assigned` or `marketplace_manager_role_unassigned`. The marketplace's GitHub push webhook is covered by `marketplace_webhook_provisioned` and `marketplace_webhook_deleted`.

4. **Check the organization level.** `org_capability_grant_added` and `org_capability_grant_removed` concern a grant on a workspace, a role, or a cloud account linked in the Verification Portal. Nearby types are `org_analytics_api_capability_updated`, `org_bulk_delete_initiated`, `org_ban_appeal_submitted`, `invoice_collection_method_updated` and `managed_organization_setup_completed`, the last for a managed AWS Marketplace organization.

5. **Keep paging.** A page can hold fewer than `limit` activities while `has_more` is `true`, so continue until it is `false`.